**What technology is behind Claude's connectors?**

*Curious developer here. How does Claude talk to so many different apps? Is each integration some proprietary thing?*

Connectors, which link Claude to outside tools, are powered by the Model Context Protocol, or MCP. It is an open standard, not a proprietary one. A handy comparison is USB-C for AI: MCP is a universal standard that gives Claude a single, consistent interface for connecting to many different applications.

The openness matters for someone like you. Because MCP is an open standard, developers can build a connector for any tool, and connectors built on it work with Claude. If you build or find a custom connector, install it only when it comes from a trusted source.